**The GJSON path `{id,name,model}` in `--transform`**

`--transform` reshapes a Claude API response in the `ant` CLI before it prints, using an expression in GJSON path syntax. The path `"{id,name,model}"` keeps those three fields and drops the rest. On a list endpoint it runs on each item separately, not on the envelope that wraps the items; `--format raw` is the exception and targets the envelope.

```bash
ant beta:agents list --transform "{id,name,model}" --format jsonl
```

```jsonl
{"id": "agent_011CYixHhtUP...", "name": "Coding Assistant", "model": "claude-opus-5-6"}
```